**Q: New to this. If the Claude Code VS Code extension runs a local server, how does it know the thing connecting is allowed in?**

It checks a token. The Claude Code CLI reaches VS Code through a local MCP server named `ide`, which the extension runs. Each time the extension activates, it generates a fresh random auth token and writes it to a lock file at `~/.claude/ide/<port>.lock`, where `<port>` is the server's port. If VS Code was started with `CLAUDE_CONFIG_DIR` in its environment, the file goes in `$CLAUDE_CONFIG_DIR/ide/` instead.

To connect, the CLI must present that token as the `X-Claude-Code-Ide-Authorization` header. The server isn't something you configure, and the token is replaced on the next activation.